Adding a dialer and call logging to a CRM with Zoom Phone involves Smart Embed together with the Phone APIs. For those flows, the partner-built Zoom plugin for Claude draws on three skills, namely `phone`, `zoom-oauth` and `zoom-webhooks`. The plugin's `zoom-general` skill, in the anthropics/knowledge-work-plugins repository, files this work under Zoom Phone Smart Embed CRM Integration, linked to `use-cases/zoom-phone-smart-embed-crm.md`.